Consider a folder of standalone Python scripts that call the Claude API, with no `pyproject.toml`, requirements file or `Pipfile` naming the SDK. There is no pin to edit, and inventing a dependency file is the wrong fix. The same holds when the SDK comes in through some other package. Update the scripts, then supply the install command that brings in version 1.x of `anthropic`.